No keys and no key URL appear in this definition for Okta under Claude API Workload Identity Federation:

```json
{
  "name": "okta-prod",
  "issuer_url": "https://acme.okta.com/oauth2/aus1a2b3c4d5e6f7g8h9",
  "jwks": { "type": "discovery" }
}
```

It gives the Okta custom authorization server's URL, and Anthropic finds the JSON Web Key Set (JWKS) by following the `jwks_uri` that Okta lists in its `.well-known/openid-configuration` discovery document. The resource defined here is a federation issuer in JWKS discovery mode.